A fact-checker at an asset manager has an hour to confirm an AI-written preview and wants all its claims in one list. In the report template of S&P Global's earnings-preview-beta skill, that list is the Appendix, the final section, placed after all figures. It must begin with a disclaimer:

```html
<div class="ai-disclaimer">Analysis is AI-generated — please confirm all outputs</div>
```

The table below it has four columns, Ref # | Fact | Value | Source & Derivation, and holds one row for each unique claim in the report, numeric or not. Rows fall into six groups: Quarterly Financials, Valuation, Transcript Claims, Estimates & Consensus, News & Analyst Commentary, and Stock Performance. Subheading rows with the `appendix-group` class separate the groups, so she can work through one category at a time.